The CISA Known Exploited Vulnerabilities (KEV) catalog lists vulnerabilities that are confirmed to be under active exploitation. In its post "Preparing your security program for AI-accelerated offense," Anthropic recommends patching everything on the KEV catalog immediately. It further advises that any item on the list which is reachable from a network should be treated as an emergency.